Ninety days after upload is the latest expiry that a Claude Files API file can be given, and one hour after upload is the earliest. Expressed in seconds, those limits are 7,776,000 and 3,600. Fractions are out, since the lifetime must be a whole number, and the countdown begins at the upload itself. A C# developer on SDK 12.41.0 or later, sending no beta header, supplies this number once, with no later change possible, through `FileUploadParams.ExpiresInSeconds`.

```csharp
FileMetadata longest = await client.Files.Upload(new FileUploadParams
{
    File = File.OpenRead("catalog.pdf"),
    ExpiresInSeconds = 7776000, // the maximum
});
```